**We manage our Anthropic workspaces with Terraform, and a teammate asked who originally added one of our service accounts to a workspace. Does the provider expose that anywhere?**

It does. The `anthropic_workspace_service_account` resource in the Anthropic Terraform provider (public beta) represents a service account's membership in a workspace, and its `created_by_actor_id` attribute holds the tagged ID of the actor who created that membership. The value is a String in one of two forms, `user_...` or `svac_...`. The second prefix is the one that appears on service account IDs such as `svac_01SDCCSbTxrXDpWc1phhtcfK`. Because the attribute is read-only, you can read it but cannot set it in your configuration.